A frontier model at low effort can cost less per attempt than another model at high effort. Anthropic's internal agentic-coding benchmark recorded 88.4% at $1.38 USD per attempt for Claude Opus 5.5 alone at `high`, over five attempts per task. A similar score, 88.9%, was reached for $1.05 USD per attempt by a model tried only once per task. That model was Claude Fable 5.2, the frontier model among those measured, running alone at `low` effort.